Jun's script asks the Claude API to reorganize a memory store, reads the reply, finds no result in it, and logs a failure. Nothing is actually wrong.

The script calls `POST /v1/dreams` (beta, sent with `anthropic-beta: dreaming-2026-04-21`; the Dreams API is in research preview). That call starts a dream, an asynchronous job that reworks a memory store using past sessions. The immediate response has `status` set to `pending` and an empty `outputs` array:

```json
{"type": "dream", "id": "drm_...", "status": "pending", "outputs": []}
```

This excerpt omits the other fields. Jun should poll the dream until `status` becomes `completed`, `failed`, or `canceled`. Those three statuses are final: once a dream reaches one, its status never changes again, so the loop can stop there. A loop that waits only for `completed` would keep polling forever on a failed or canceled dream.